**Your own CA for a Claude Enterprise MCP tunnel**

**Your own CA** is the second certificate option to consider for an MCP tunnel in Claude Enterprise, after **Your own server certificate**. It suits a deployment that can't be given a setup token (the Owner-issued token that adds or revokes a CA) or can't have access to `api.anthropic.com`. You create the certificate authority (CA) yourself, and its key is held in the deployment.